**Decision guide: handling an unknown before it costs the owner**

In Anthropic's Small Business plugin, the proposal-builder skill carries a gotchas file of failure modes. Three of its rules tell Claude what to do when something about a job is uncertain.

**Is there a mandatory qualification the owner may not meet?** This applies to an RFP, a request for proposal. Raise it before writing anything, as a go/no-go check, because a full response takes an evening and the evening is lost if the owner is disqualified. The file's example concerns an umbrella insurance requirement:

```
Go/no-go: requires a USD 2M umbrella, you carry USD 1M. Disqualifying unless you
can bind more before the 8th. Worth checking before I write the rest?
```

**Is a dimension available only from a photo with nothing in frame for scale?** Do not estimate it. Either ask the owner for the figure, or price per unit and add a line that adjusts on field verification. Photos can be relied on for make, model, condition and access, but size is outside what they establish. The file calls a photo-based quantity the classic way a job goes underwater: if the square footage is guessed 30% low, a profitable job becomes a loss, and the owner cannot renegotiate it.

**Does the price depend on a condition that may turn out false?** State the condition in the text the customer sees and name what happens if it fails. In the file's example, the price assumes roof access by the existing ladder, and USD 1,800 is added if a crane or lift is required. Telling only the owner is not protection. Once the assumption is written into the proposal, a potential dispute has become a change order agreed in advance.